A spinner that keeps turning may hide a failed request, and a button that ignores clicks may hide a script error. When Claude operates a browser through the Claude API's browser use tool, it can diagnose such pages from their logs instead of taking repeated screenshots. The member that exposes the failed request is `read_network`, which lists a tab's network requests, and the one that exposes the script error is `read_console`, which lists its console entries. These are optional members, disabled until you set `"enabled": true` for them in the `configs` of the `browser_toolset_20260801` entry.